**Q: I'm new to this. Besides Anthropic credentials, what outside accounts does the claude-quickstarts road trip planner want, and will they cost me anything?**

Anthropic's road trip planner quickstart needs keys from two vendors, and both have a free option. `NATIONAL_PARK_SERVICE_API_KEY` comes from <https://www.nps.gov/subjects/developer/get-started.htm>; it is free and is emailed instantly. `WINDY_API_KEY` comes from <https://api.windy.com/point-forecast/docs>, and the one to get is the free tier of Windy's point-forecast product.

Both values belong in `.env`. Create that file by copying the example, then fill in the two keys:

```bash
cp .env.example .env   # then fill in the two vendor keys
```